Marco, a backend developer, has been told that his team's project will be checked for vulnerabilities next sprint. The code lives on GitHub, and he wants to know the steps from the first scan to a finished fix.

For Anthropic's Claude Security the sequence runs as follows. The team connects a GitHub repository, and Claude Security scans it with Claude Mythos 5.1. Findings that have been validated come back with confidence ratings and suggested patches. Marco can then open them in Claude Code on the web and make the fix there.

One detail affects what he should expect in the last step. The scan itself uses Claude Mythos 5.1, while the fixing in Claude Code on the web is done with the models available in the team's account.